In the Claude Console, the session viewer shows what an agent did during a Claude Managed Agents session, and using it requires no code. Access is limited to Developers and Admins. The viewer is one of three tools for observing a session in Managed Agents, which is in beta. The session's `usage` totals (spelled `Usage` in the C# and Go SDKs) report what the agent's work consumed. OpenTelemetry tracing brings the session's turns, model requests, and tool uses into your own observability platform.